The International Committee of Medical Journal Editors (ICMJE) criteria are the basis for authorship in protocols written with the clinical-trial-protocol skill from Anthropic's life-sciences repository. The four criteria are substantial contributions to conception/design or to data acquisition, analysis or interpretation; drafting the manuscript or revising it critically for intellectual content; final approval of the version to be published; and agreement to be accountable for all aspects. Sponsor representatives may be co-authors if they meet the criteria, and the steering committee or principal investigator (PI) resolves authorship disputes.